**The 30-second KMS roundtrip in the Claude API**

Up to 30 seconds is how long Anthropic waits for the outcome when it tests a customer's configured KMS (key management service) key. The test is a roundtrip made of an encrypt step and a decrypt step against that key. In the Claude API, this check runs when a caller sends `POST /v1/organizations/external_keys/{external_key_id}/validate`, the endpoint called Validate External Key.